**I take more-gohighlevel-tools to be the fallback skill in the Workflow Builder for GoHighLevel plugin, for requests the other skills don't handle. Have I got that right?**

You have. The skill's description in the plugin's Claude marketplace listing says to use more-gohighlevel-tools when no other installed skill fits. It reads or changes any part of GoHighLevel other than workflows, and it shows everything MakeBox can do there. The listing for Workflow Builder for GoHighLevel says users get all MakeBox tools for GoHighLevel, more than 700 actions for contacts, conversations, calendars, deals, invoices, emails, social posts, AI agents and more. Workflow tasks have their own skills in the plugin, such as design-automation, change-automation and audit-automation.